Giving Claude Code browser control through Playwright takes one terminal command on a machine with Node.js 18 or later. Claude Code starts this Model Context Protocol (MCP) server by running `npx` on the `@playwright/mcp@latest` package, and the package should install with no prompt, which is the job of the `-y` flag. Put together, the registration reads:

```bash
claude mcp add playwright -- npx -y @playwright/mcp@latest
```